The orchestrator call in the Claude Cookbook's decomposed claims agent (August 9, 2026) is one Messages API request through Anthropic's Python SDK. `SONNET` is the notebook's model constant, `RULE_CARD` the condensed decision rules, `terminal_tools` the final-action tools, `facts` the subagents' findings, and `TERMINAL` a mapping from tool name to verdict.

```python
r = client.messages.create(
    model=SONNET,
    max_tokens=2048,
    thinking={"type": "adaptive"},
    output_config={"effort": "medium"},
    system=RULE_CARD,
    tools=terminal_tools,
    messages=[
        {
            "role": "user",
            "content": f"Claim {claim['id']}: {claim['summary']}\n\nFindings:\n"
            + "\n".join(facts),
        }
    ],
)
verdict = next((TERMINAL[b.name] for b in r.content if b.type == "tool_use"), "NONE")
```

The first `tool_use` block supplies the verdict, and `"NONE"` is returned when there is none.